**Q: My app will run inside the Zoom Contact Center desktop client. My understanding is that Claude's Zoom plugin keeps that kind of project on the Zoom Apps SDK. Correct?**

Yes. The `build-zoom-contact-center-app` skill, in the partner-built Zoom plugin of the anthropics/knowledge-work-plugins repository, has a routing guardrail, a short set of rules telling Claude which path fits which kind of integration. Its rule for this case reads: "If the user is building an app inside the Zoom Contact Center desktop client, stay on the Zoom Apps SDK path and use this skill plus `zoom-apps-sdk`."

Two skills therefore apply to your project together: `build-zoom-contact-center-app` as the Contact Center reference, and `zoom-apps-sdk` for the Zoom Apps SDK path. The guardrail's web, Android and iOS routes cover other cases.